**Can a personal Claude account on a work email stay active alongside Claude Enterprise?**

A member who hopes to keep a personal Claude account under a work email by ignoring the migration prompt will lose it anyway, and receives a fresh organization account when the 30 days run out. Migrating conversations and projects or choosing a fresh start also ends with the personal account deactivated. All three paths follow from the domain claim, the irreversible step through which a Claude Enterprise organization brings in the accounts on its email domain.